**Q: If I give an autonomous agent access to viaNexus vAST, what stops it from pulling datasets we haven't paid for? Do I have to write filters on my side?**

The restriction is enforced on the server. vAST (viaNexus Agentic Service Technology), which powers the viaNexus MCP server listed in the Claude marketplace, applies row-level permissions server-side. Agents automatically discover and query only the datasets that the user's subscription authorizes, so the subscription sets the limit on what an agent can reach. viaNexus presents this under the heading of granular entitlements and compliance, and it says the mechanism guarantees institutional-grade license compliance. That guarantee is the company's own claim.